Getting syntax and parameter ordering right across hundreds of terminal commands was something language models consistently failed at, and it was the most serious of three obstacles facing one coding-agent company. The other two were models losing track of instructions inside a single session and models leaving code incomplete behind a comment such as "rest remains the same." According to Anthropic's customer case study, these were the critical technical challenges faced by Emergent.